Claude, when it is used without tools, has access only to the information it was trained on. That default means it cannot provide current information such as today's weather or recent news. The limit matters to anyone building a chat app on Claude with Amazon Bedrock, because users ask about the present as well as the past. Tools, which connect Claude to external data sources through the developer's server, are the feature that removes this limitation by supplying fresh data.